Picture a GitHub repository holding several packages, mounted on a Claude Managed Agents session. A skill appears while the agent is reading files in one package, although it was absent from what the platform discovered when the session began. That behavior fits a skill stored below the repository root: session-start discovery skips it, yet reading files in its subtree can bring it up. The layout behind this is a `.claude/skills` directory placed in a package subdirectory.